Say a custom tool and its credentials live on the same machine as your self-hosted worker for Claude Managed Agents (beta), and the tool has an `always_ask` permission policy. That policy covers the model calling the tool and goes no further. The agent may still get at the tool's code or credentials without calling it, because shell commands it runs count as code on the worker's host. Those commands come through the `bash` tool, and moving the custom tool to a process the sandbox can't reach closes that route.